**How a Claude Tag artifact prompt works**

An artifact prompt in Claude Tag is a Slack message that mentions `@Claude` and names the output wanted, such as a decision doc or a customer reply. The user posts it in the thread or channel that should be turned into that output. Claude then reads the discussion and reports its progress in that thread. The draft arrives in the same thread as the progress updates. An artifact here means a generated document, page, chart or file for the team, not a chat reply.